To decide which settings apply to a mention of `@Claude`, the lookup begins at the narrowest level available and moves outward for whatever remains unset. First comes the overlay bound to the Slack channel (the channel agent scope), if one exists. Next is the overlay for the Slack workspace (the workspace agent scope), again only if one exists. Last is the org-level agent, which always exists. The `config-guide` skill in Anthropic's claude-tag-troubleshoot plugin names this ordering the resolution chain.